Re-running a blocked message on a different model produces a cache miss, and Anthropic offsets that miss with a credit. The situation arises in chats on Claude Sonnet 5.5 or Claude Sonnet 5.6 where the user is opted into automatic model switching and a flagged request moves to another model. The answering model's rates apply to the new response, while the credit for the fallback request compensates for the cache miss.